**The `experimental` field of `ClientCapabilities` (MCP 2026-07-28)**

`experimental` is an optional field of `ClientCapabilities`, the interface that describes what a client may support in the Model Context Protocol (MCP) schema, version 2026-07-28. It lists the experimental, non-standard capabilities that the client supports. Its type is a map in which every key is a string and every value is a JSON object:

```ts
experimental?: { [key: string]: JSONObject };
```